A choir director named Annelise speaks her rehearsal notes into Claude on her phone. When the app asked to use her voice chat data, she paused, curious whether the audio would be used to build a copy of her voice or to tell who is speaking.

Anthropic uses shared voice recordings to evaluate and improve voice mode and dictation, for example to check how accurately Claude understands what a person says. It doesn't use the recordings to recreate a user's voice or to recognize who the user is from their voice. If that purpose suits Annelise, she taps "Allow" to opt in; "Not now" leaves sharing off. The option is currently available only in Claude for iOS and Android, on Free, Pro, Max, and Ultra plans, and not on Team or Enterprise plans.